**The `.env` file of a Docker Compose MCP tunnel**

The `.env` file in a Claude Enterprise MCP tunnel's Docker Compose deployment directory holds four values: `TUNNEL_ID`, `TUNNEL_DOMAIN`, `PROXY_IMAGE` and `TUNNEL_CLIENT_IMAGE`. The first two identify the tunnel, and the last two pin the `tunnel-gateway` and `tunnel-client` images by digest. Replace the example values and placeholders with your own. In bash or zsh:

```bash
mkdir -p mcp-tunnel/config && cd mcp-tunnel
cat > .env <<'EOF'
TUNNEL_ID=tnl_01...
TUNNEL_DOMAIN=abc123.tunnel.anthropic.com
PROXY_IMAGE=us-docker.pkg.dev/anthropic-public-registry/images/tunnel-gateway@<gateway-digest>
TUNNEL_CLIENT_IMAGE=us-docker.pkg.dev/anthropic-public-registry/images/tunnel-client@<client-digest>
EOF
```